The `console.url` setting of a self-hosted Claude Managed Agents server has two format rules: it must use `https`, and it must have no path. The value is the address where people open the console on the server, and email alerts link to it. One exception applies to the scheme, since plain `http` works for a loopback address or `localhost` and for nothing else. This value meets both rules:

```yaml
console:
  url: https://cma.example.com
```